**Seven and fifteen days: sponsor deadlines to the FDA**

Seven calendar days is the sponsor's deadline for an initial FDA report on a fatal or life-threatening serious adverse event (SAE) that is unexpected and related, with follow-up at 15 days. Any other unexpected related SAE has 15 calendar days. Drugs use IND (Investigational New Drug) Safety Reports under 21 CFR 312.32, devices use IDE (Investigational Device Exemption) reports under 21 CFR 812.150, and the annual report summarizes SAEs. An event that is serious, unexpected and related is a SUSAR (Suspected Unexpected Serious Adverse Reaction), expedited to the FDA and announced to investigators at every site. Anthropic's clinical trial protocol skill gives these terms.